**I need to make one sweeping change that touches code all over my repository. Is there something in Claude Code built for splitting that up, or do I carve it into pieces myself?**

Claude Code can do the carving with the `/batch` command, which is intended for a large change that spans the codebase. It decomposes the change into independent units, then runs each unit in its own worktree. It is one of Claude Code's ways to run work in parallel, alongside subagents, which Claude delegates side tasks to, and `/background`, which detaches a whole session to keep running as a background agent. For a codebase-wide change, `/batch` is the one that fits.